**Q: I'm fairly new to managing our Claude Team account. I used to open a page called History in Organization settings, and now I can't find it, or Billing for that matter. Where did they go?**

They were renamed or regrouped in the new Organization settings menu that Anthropic announced for Claude on Dec 10, 2026. The page formerly called History is now named Billing history, so look for that label. Billing and Usage sit together in a new section called Spend. The menu groups pages into collapsible sections, and search is at the top of the page. As of the announcement, the new menu was rolling out on Team and Enterprise plans.